An integration developer is mapping a plant's systems into the shared workbook of the claude-for-manufacturing plugin and needs the set of columns common to all tabs. The consolidated dataset contract lists eight that appear on every entity tab.

Five are required: `site`, `source_system`, `source_ref`, `as_of` and `join_status`. Three have the behavior the contract marks "Degrades" and may be null: `mismatch_class`, `contradicted_by` and `integrity_flags`.

The developer's first draft stamped each row with the time of the pull, which is wrong for `as_of`. That column is a timestamp with zone that records when the source recorded the data, not when it was read. A value from the contract's worked example shows the form:

```
2026-09-07T14:22:00-04:00
```

`source_ref` holds a file and row or a connector record ID, and `join_status` is an enum.